Each night, the eval job for a birdwatching identification chat on Claude Mythos 5.1 samples a fresh batch of conversations. The developer has changed how oversized photos are dropped from history and plans to compare tonight's number with last week's.

Media removed by a size cap edits earlier turns, and under preserved thinking the Claude API rejects or drops any `thinking` block whose recorded conversation no longer matches what was sent. Validating the fix against an eval is an A/B/C experiment, and all three arms use one frozen set of inputs: the current harness's existing score, the current harness with `drop_block` (mismatched reasoning is dropped, not failed), and the fixed harness with `drop_block`. A nightly resample breaks that condition. The developer should pin the inputs behind the baseline score and feed exactly those to both `drop_block` runs, with that setting kept in the eval runner's configuration.